Someone building a quiz generator for a pub trivia app wants Claude to work harder on tricky rounds. She chains `.effort(...)` onto her Java request builder next to `.model(...)` and `.maxTokens(...)`, and the build fails because the method cannot be found.

The Claude Java SDK has no `.effort()` method directly on `MessageCreateParams.Builder`. Effort, the setting that controls thinking depth on models such as Claude Opus 5.6, is nested inside `OutputConfig`. She imports `com.anthropic.models.messages.OutputConfig`, calls `.effort(...)` on that class's own builder with an `OutputConfig.Effort` value, and hands the result to `.outputConfig(...)`:

```java
import com.anthropic.models.messages.MessageCreateParams;
import com.anthropic.models.messages.OutputConfig;

MessageCreateParams params = MessageCreateParams.builder()
    .model("claude-opus-5-6")
    .maxTokens(16000L)
    .outputConfig(OutputConfig.builder()
        .effort(OutputConfig.Effort.HIGH)
        .build())
    .addUserMessage("Write five hard geography questions with answers.")
    .build();
```